A volunteer coding a tutoring charity's booking site wants a button that sends tutors to Zoom to approve access, and he needs to know what the link must contain.

The PKCE guide in the Zoom plugin (Anthropic's knowledge-work-plugins repository) shows the sequence. PKCE, short for Proof Key for Code Exchange, uses a random secret called `code_verifier` and its SHA256 hash, `code_challenge`. The app generates both, stores the verifier for the later token exchange, and redirects the user to `https://zoom.us/oauth/authorize` with five query parameters:

```javascript
const authURL = new URL('https://zoom.us/oauth/authorize');
authURL.searchParams.set('response_type', 'code');
authURL.searchParams.set('client_id', process.env.ZOOM_CLIENT_ID);
authURL.searchParams.set('redirect_uri', process.env.ZOOM_REDIRECT_URL);
authURL.searchParams.set('code_challenge', code_challenge);
authURL.searchParams.set('code_challenge_method', 'S256');

res.redirect(authURL.toString());
```

Zoom stores the challenge during authorization, so it can later check that the verifier the app submits hashes to the same value.